**The Webinars tag in the Zoom plugin's Meetings API reference**

`skills/rest-api/references/meetings.md` is the Zoom Meetings API endpoint inventory inside the partner-built Zoom plugin in Anthropic's knowledge-work-plugins GitHub repository. It groups endpoints under 19 tags, and the Webinars tag is the biggest of them, with 53 operations. Every path it lists is relative to one base URL:

```
https://api.zoom.us/v2
```

Scope names are defined per operation, so the file directs readers to the Zoom API Hub operation page to confirm the exact scopes before implementing a call.